Why would a federation rule created through the API, with no lifetime given, show 3,600 seconds while one made in the Claude Console shows 600? The API falls back to 3,600 when a request leaves out `token_lifetime_seconds`, whereas the console's guided setup suggests 600 and pairs it with `oauth_scope=workspace:developer`. Both suggestions are editable for workloads with other lifetime or scope needs. They are the prefilled values of the Connect workload wizard for Workload Identity Federation on the Claude API.